An insurance firm's claims-lookup tools are meant to be available in Claude, but the Kubernetes pods that carry the link never become Ready. The engineer has been testing DNS and ports by hand, one guess at a time.

The tunnel client of a Claude Enterprise MCP tunnel has a built-in `doctor` command for a client that never connects. It runs a set of checks, and she fixes the one that fails. On a Helm install, she picks a pod that isn't Ready and puts its name in place of `<pod>`:

```bash
kubectl -n mcp-tunnel exec <pod> -c tunnel-client -- \
  /tunnel-client doctor --config /etc/tunnel-client/config/tunnel-client-config.yaml
```

The pod's status should be `Running`. Any other status calls for the steps for a rollout that doesn't finish. If her install isn't named `mcp-tunnel`, she substitutes its own name.